To let Claude carry on during a long build, give the build its own custom tool instead of routing it through a shell:

```json
{
  "name": "run_build",
  "description": "Build one package. A build takes minutes.",
  "input_schema": { "type": "object", "properties": { "package": { "type": "string" } }, "required": ["package"] }
}
```

A `run_build` call can be answered with `status: "running"` under async tools on the Claude Messages API (Claude Opus 4.8 and newer models). The same command sent through the bash tool could not, because calls to Anthropic-schema client tools, including bash, text editor, memory and computer use, can't be async.